**In the Claude Console there's a "Safety Case and Transcript storage" setting. How do I set that through the Admin API, and does it need its own call?**

That setting is `inference_data_privacy.transcripts_storage`. Under Enterprise Frontier Safeguards (EFS, in beta), it sends Transcripts and Safety Cases to your Amazon S3 bucket. Set it to type `external` with the same ID as `safeguards_storage`, the field for Sealed Safety Data. One request can carry both, as this Python example shows:

```python
client = anthropic.Anthropic()

workspace = client.beta.organization.workspaces.update(
    "wrkspc_01JwQvzr7rXLA5AGx3HKfFUJ",
    inference_data_privacy={
        "safeguards_storage": {
            "type": "external",
            "external_storage_id": "estrg_01SDCCSbTxrXDpWc1phhtcfK",
        },
        "transcripts_storage": {
            "type": "external",
            "external_storage_id": "estrg_01SDCCSbTxrXDpWc1phhtcfK",
        },
        "human_review": {"type": "disabled"},
    },
    betas=["efs-2026-10-01"],
)
```

If either field fails a check, Anthropic stops the entire request.